In Claude Platform OAuth, the string `org:billing_attribution` names a deprecated scope for Linked billing. Linked billing is the beta feature that lets customers pay for the Claude usage in your product through their own Claude organization. An OAuth app can carry this scope if it was created before `billing:attribution` existed. The two names look alike but behave differently: a customer who approved only the deprecated one receives no token of their own, and your app bills that customer only as its operator service account.